**My loop quits as soon as it sees session.status_idle, since idle means done. But my Claude Managed Agents run never finishes its answer. What gives?**

Idle doesn't always mean finished. When `stop_reason.type` is `requires_action`, the agent is waiting on one of your custom tools, and `stop_reason.event_ids` lists the IDs of the pending `agent.custom_tool_use` events. Run those tools and send back `user.custom_tool_result` events. Exit only on another stop reason, such as `end_turn` or `retries_exhausted`. With the Python SDK's beta Sessions API, inside the loop over stream events:

```python
if event.type == "session.status_idle":
    if event.stop_reason.type != "requires_action":
        done = True
        break
    for event_id in event.stop_reason.event_ids:
        call = pending_tool_calls.pop(event_id)
        # run the tool with call.input and collect its result
```

`pending_tool_calls` is a dict you fill earlier, storing each `agent.custom_tool_use` event under its `id`.